Error CS9174 in a C# project that calls the Claude API points to a message whose `Content` was given a bare `[...]` collection expression. Replacing the brackets with `new List<ContentBlockParam> { ... }` clears it. The restriction does not extend to `Messages` on `MessageCreateParams`, which accepts the bracket syntax, so working code uses both forms side by side.

```csharp
Messages =
[
    new UserMessageParam
    {
        Content = new List<ContentBlockParam>
        {
            new TextBlockParam { Text = "What color is the grass?" },
        },
    },
],
```